Message order on the adopting request, the first Claude API request to carry a new on-demand `compaction` block (beta `compact-2026-09-04`), is as follows:

```text
1. compaction block
2. kept turns (left unsummarized)
3. new user turn
4. role: "system" message
```

The final message re-declares the system instructions and tool changes that lapsed with the summarized messages, and it remains in that spot on later requests. Moving it up between items 1 and 2 breaks the thinking in the kept turns.